**`context.member` and `context.input` in a computer `confirm`**

`context.member` holds the tool's name and `context.input` holds its input (`ctx.member` and `ctx.input` in TypeScript). Both belong to `BetaComputerConfirmContext`, the object passed to a `confirm` callable in the beta computer toolset of the Claude SDKs. Python imports it from `anthropic.tools.computer`, TypeScript from `@anthropic-ai/sdk/helpers/beta/toolsets`. The callable answers with a boolean, may be async in TypeScript, and goes to the driver's constructor. `MyDesktop`, `display` and `ask_user()` below are your own.

```python
from anthropic.tools.computer import BetaComputerConfirmContext

def confirm(context: BetaComputerConfirmContext) -> bool:
    return ask_user(f'Allow the "{context.member}" tool?')

desktop = MyDesktop(display, confirm=confirm)
```